Dana, an agency IT lead, has pointed Claude Desktop at Claude for Government on her team's laptops. She now wants a notice shown in the app and a cap on usage, and she has started a spreadsheet for visiting each laptop to change settings by hand.

The visits are unnecessary. Each device needs the bootstrap address, the setting that tells Claude Desktop where to reach Claude for Government. Once it is in place, everything else that governs the app is controlled through the tenant and organization configuration pages in the Claude for Government portal. Those pages cover which products and features are available, model access, connectors, usage limits, and a banner message. The notice is set there as a banner message and the cap as a usage limit, and the configuration is delivered to each user when they sign in.